A scientist at a small biotech company ran a cleanup pass on data from a tissue her team had never sequenced before. The plots do not match what she knows of its biology, and she asks whether the first result must stand.

It need not. The single-cell-rna-qc skill, in the bio-research plugin of Anthropic's knowledge-work-plugins repository, recommends iterating if needed, because quality control (QC) parameters for single-cell RNA-seq may need adjustment based on the specific experiment or tissue type.

She can rerun `scripts/qc_analysis.py` with different settings. `--mad-counts`, `--mad-genes` and `--mad-mt` set the MAD outlier-detection thresholds for counts, genes and mitochondrial percentage. `--mt-threshold` sets a hard mitochondrial percentage cutoff, `--min-cells` sets the gene filtering threshold, and `--output-dir` chooses where results are saved. `--help` lists the current default values.